**C# dev here. I can't find anywhere to pass a model name per request in Claude Managed Agents. How do I move to a freshly released Claude model?**

In Claude Managed Agents (beta), the model belongs to the agent definition, the configuration that the server stores and versions for your agent. To adopt a newly released model, update the agent's `Model` field. It's spelled `Model` in C# and Go, and `model` elsewhere.

The switch applies to the next session that you create. Certain cases keep the old model even after the update, so don't assume that every later session has moved over.

Be aware, too, that the update replaces the whole `Model` value. Send along any effort, speed or inference geo setting that you want to keep.